**Q: Where do the arrows go in a tres-tx-story diagram?**

The `tres-tx-story` skill in the TRES Finance plugin for Claude Code spaces arrows evenly, 34px apart, centred on `node_centre_y`, the vertical centre of the nodes. With `N` non-gas arrows, the first sits at node_centre_y − ((N−1) × 34) / 2, and each later arrow adds 34. Three arrows around a centre of 101 therefore land at 67, 101 and 135. Outflow arrows, running from wallet to contract, use the left half of the diagram. Inflow arrows, running from contract to wallet, use the right half. One special case applies: with exactly one inflow and multiple outflows, the inflow arrow is centred at `node_centre_y`.